**Code review: adding a dashboard frame to an MCP App**

The connector under review has a Verified listing in Claude's Connectors Directory. Its MCP App view, one rendered instance of the app's UI, already embeds the team's editor. This change adds a second embedded site:

```html
<iframe src="https://editor.example.com"></iframe>
<iframe src="https://dashboard.example.com"></iframe>
```

**Comment 1: the new origin is not declared.** The server still declares only the editor. Each origin in an `<iframe>` needs its own entry in `_meta.ui.csp.frameDomains` on the view's `ui://` resource, with `_meta` on the content item that the `resources/read` handler returns. Please change it to:

```json
{
  "_meta": {
    "ui": {
      "csp": {
        "frameDomains": [
          "https://editor.example.com",
          "https://dashboard.example.com"
        ]
      }
    }
  }
}
```

**Comment 2: the listing has to allow it too.** Under a Verified listing, a site loads only when the listing allows its origin. The dashboard origin is newly declared, so it can't load until the listing allows it as well.

**Comment 3: the failure is silent.** When Claude blocks an origin for a directory connector, the view still opens, the `<iframe>` doesn't show the site, and Claude displays no message. Users would get no explanation for the missing dashboard, so add a fallback in the view before merging.

**Comment 4: sign-in is missing from the plan.** The description assumes that the dashboard will know who the user is. Claude passes no session to an embedded site, so describe how users sign in.

**Comment 5: device features.** The dashboard has a photo capture screen. Check which device features this connector's views lose, since the camera is one example, and confirm what that screen does without it.